A board-game publisher checks dozens of rulebooks at once. Its rules checker is a carefully configured agent, while the jobs around it, such as listing components, are simple and change with each game.

Dynamic workflows in Claude Managed Agents (beta) cover both needs. The session's agent writes a workflow and starts a run, and each thread of that run executes one of two kinds of agent.

- **Listed agents** come from `workflows.predefined_agents`. Each runs with its own configuration, just as a roster agent does when a coordinator delegates to it. The rules checker belongs in this list.
- **Workflow-defined agents** get their system prompt from the workflow and run on the session agent's model. These suit the component-listing jobs.

The publisher lists the checker so that its prompt and model are used, and lets the workflow define the helpers for everything else.